**Should I run a five-minute countdown in my app so I know when a Claude message thread has expired?**

Skip the countdown. A message thread, the short-lived server-side conversation offered in beta by the Messages API, should be expected to last 5 minutes after the last stored response. It might end sooner, though, or the API might keep it for up to 1 hour.

Simply send the continue request with `"thread": {"type": "continue", "previous_message_id": "<previous id>"}`. If the API answers with `thread_not_found`, replay: put the full conversation, your new messages, `system` and `tools` into a new request with `"thread": {"type": "create"}`, then carry on from that response's `id`.